After a database crash, a developer at an engineering firm rebuilds an internal "who worked on what" timeline by pulling Claude activity again from the start of the year. The rebuilt timeline has blank document names even for March.

The blanks are expected. On September 24, 2026, the Compliance API Activity Feed stopped returning file names, project document names, and artifact titles. The `filename` and `title` fields on file, project document, and artifact activities became always empty or omitted, and that included activities recorded before the change. Fetching old records again does not restore them.

The ID on each activity is the way back to a name. A Compliance Access Key with the `read:compliance_user_data` scope can look up the name or title by that ID. The rebuild job needs a second step that performs this lookup, and code that tolerates both an empty and a missing field.